**Adding, renaming, or retiring a workspace on Claude Platform on AWS**

A team on Claude Platform on AWS that needs another workspace, a new name for an existing one, or an old one archived has three routes. For programmatic changes, it calls the workspace endpoints of the Admin API. For changes in a browser on the AWS side, it opens **Workspaces** in the AWS Console. Someone signed in to the Claude Console as Admin can do the same on that console's own **Workspaces** page.